To get from raw material to a ranked report, an agent that reviews code, pull requests or documentation can follow six steps. It gathers context, makes an initial scan for obvious issues, and then performs a deep analysis. Next it synthesizes findings by grouping related issues, prioritizes them by severity, impact or urgency, and generates the report. This sequence, given to an agent addressed as an expert analyzer, is the Analysis Process of Pattern 1 in `system-prompt-design.md`, from Anthropic's plugin-dev toolkit for Claude Code.